An IT team that wants to control Claude Desktop 3P settings from one place, without deploying an MDM (mobile device management) profile or running a bootstrap server, can have Anthropic host the configuration. Administrators then manage the settings in a web browser, while Claude Desktop sends its model requests to the organization's inference provider. This hosted option is called the Enterprise Admin Console.